Marco administers his company's Slack workspace. An engineer asks him whether she must log Claude into the monitoring system again each time a new outage channel opens, and what happens with a tool that nobody has hooked up.

The README of Anthropic's claude-tag-oncall plugin answers both questions. It says Claude's tool access comes from agent connectors, which are connections a workspace admin sets up once for Claude, under Claude's own identity. Because they belong to Claude rather than to one person or channel, they work in every channel and every session. Marco does the setup one time, and the engineer has nothing to repeat.

When a tool isn't connected, Claude works from what the people present can paste, export, or link. The engineer can drop a log excerpt, an exported file or a link into the thread.